**Q: Has Gumroad already launched AI tools for things like legal documents and content moderation?**

Anthropic's case study on Gumroad presents those as areas under exploration, not as launched features. Sahil Lavingia, founder and CEO of the e-commerce platform for digital creators, outlined the prospects in two parts. For creators, he said, "We're exploring ways AI can help creators improve product descriptions and generate new product ideas." He then named three more: "We're also exploring AI applications for legal document generation, natural language account management, and automated content moderation." That makes five ideas Gumroad was looking into when the case study about its use of Claude was written.